**Stopping a work item with AWS credentials**

With an AWS access key ID, secret access key, session token, region and workspace ID, curl can sign a request that stops a work item in a self-hosted environment. The key pair goes in `--user "$AWS_ACCESS_KEY_ID:$AWS_SECRET_ACCESS_KEY"`, and the signing option is `--aws-sigv4 "aws:amz:$AWS_REGION:aws-external-anthropic"`. The token is sent as `x-amz-security-token: $AWS_SESSION_TOKEN` and the workspace as `anthropic-workspace-id: $ANTHROPIC_AWS_WORKSPACE_ID`. The target URL is:

```
https://aws-external-anthropic.$AWS_REGION.api.aws/v1/environments/$ENVIRONMENT_ID/work/$WORK_ID/stop
```

That is how the beta Stop Work endpoint is reached on Claude Platform on AWS.